A cloud administrator, Tomasz, learns that his company's Cloud Storage bucket failed a verification check for Claude on Google Cloud's Agent Platform. Anthropic uses several accounts to reach the bucket, and he wants to know which one the failure is about.

The `role` field answers this. It appears on each failed storage check in a user profile's Google-managed data controls, which the Claude API returns from `GET /v1/user_profiles/{user_profile_id}/providers/google/data_controls`. The endpoint is in beta and needs `google-managed-data-controls-2026-09-01` in the `anthropic-beta` header.

When a check is about one of the accounts that Anthropic uses to reach the bucket, `role` gives that account's kind of access: `ingest`, `read`, `maintenance`, `media_erasure` or `verify`. On any other check, `role` is `null`. Anthropic may add values, so a script that Tomasz writes should handle both `null` and role names outside those five.